Mitochondrial percentage (MT%), the share of a cell's counts from mitochondrial genes, is filtered in two ways under the scverse guidelines in the single-cell-rna-qc skill of Anthropic's bio-research plugin. The first is a threshold of 3 MADs (Median Absolute Deviations) applied to raw percentages that are not log-transformed; it is more stringent because high MT% strongly indicates dying cells. The second is an additional hard threshold of 8% mitochondrial content, a conservative cutoff that works across most tissues. It should be adjusted higher, to 10-15%, for metabolically active cell types.